**Transparency log verification: who can do it, and whether it is required**

Verification of the Access Transparency transparency log (beta) is not mandatory. Anthropic maintains the log for your organization regardless of whether anyone checks it, and verification is simply how you examine the log yourself. The work can also be done by an auditor, who follows the same steps on a sample of events that you hand over. The auditor needs an API key with the Activity Feed scope.